**Trying a new appearance for the Claude Code panel in VS Code**

People who use Claude Code inside VS Code can try out a different look for its panel, an option introduced with release 2.1.333. One condition comes with it: a reload is needed before the new appearance shows, so nothing changes until then. The option is controlled by the setting named `claudeCode.newLook`.